**We only trim history in an error handler, when a request overflows the context. Does a rare path like that belong in a preserved thinking audit?**

Yes. Context-length recovery after an error alters messages already sent, and on Claude API models with preserved thinking (Claude Opus 5.5 among them) that invalidates the `thinking` blocks after the edit.

Audit every path that shortens, summarizes, reorders or rewrites sent messages: sliding windows, keep-last-N, client-side summaries, "micro-compaction" of old tool results, and media caps. Where you summarize, record whether any turns are replayed verbatim after the summary, because that decides which fix recipe applies. The API's own threshold compaction and context editing never count as edits, since the check compares the conversation as you sent it.